**Worked example: a Claude Pro subscriber reaches the five-hour limit in Claude Code**

Dana has an individual Claude Pro plan. She spends the morning drafting a design document in the Claude desktop app, then opens Claude Code in her terminal to refactor a module. Both activities count against the same limits, because Pro, Max, and Ultra limits are shared across Claude and Claude Code. A warning message appears as she nears her five-hour session limit, and she runs `/status` to see her remaining allocation.

The limit arrives midway through a response. Claude Code shows "Usage limit reached · wrapping up" and keeps working briefly to finish the current step. This is the wrap-up allowance, a small, capped amount of usage that counts toward her weekly limit. It doesn't cover a new message sent after the limit, and since it is rolling out gradually, another Pro account might not have it yet. On Pro it applies up to once per weekly usage period. A Max subscriber could receive it at each five-hour limit, within the weekly limit.

Dana's options on Pro are these:
- Enable usage credits, which let her continue after the five-hour or weekly limit.
- Switch to a Claude Console account and purchase API usage credits, which suits an intensive coding sprint.
- Upgrade to Max, if she hit limits consistently and needed more capacity for larger repositories.
- Wait for the limits to reset.

Claude Code presents the option to continue with API credits. Accepting would bill that usage at standard API rates, distinct from her plan's pricing. Dana wants to stay strictly within her Pro allocation, so she declines and resumes after the usage period resets.